A backend developer at a small consultancy must feed everything said in a Zoom call to the firm's own speech-to-text service. She wants all voices in one stream and a sample set of values to start from.

The Zoom plugin for Claude gives an example audio configuration for Zoom RTMS in its media-types reference:

```javascript
const audioParams = {
  content_type: 1,  // MEDIA_CONTENT_TYPE_RTP
  sample_rate: 1,   // 16kHz
  channel: 1,       // Mono
  codec: 1,         // L16 (PCM)
  data_opt: 1,      // Mixed stream (all participants)
  send_rate: 20     // 20ms intervals
};
```

The first five values are codes, so the repeated 1 means something different on each line: RTP content, a 16kHz sample rate, one channel, the L16 (PCM) codec, and a mixed stream. The mixed stream is what she asked for, since `data_opt: 1` carries all participants together. The last value sets 20ms intervals, the recommended send rate.